Attackers adapt as soon as they learn that a defensive tool exists, which is why Anthropic's July 22, 2026 article calls cheap and responsive iteration especially crucial in cybersecurity. One team met this need with evals, which were part of its agent build from the start and grew into a suite running many scenarios at the same time. With that suite, changes as large as a model upgrade or a full refactor of the memory system could be made safely. The team was Outtake's, building the Recon Agent on Claude.